The Grafana Cloud plugin for Claude reaches a user's Grafana Cloud stack through a single hosted MCP endpoint, according to its Claude marketplace listing. Everything the plugin offers goes through that one endpoint: queries over metrics, logs, traces, and profiles, incident investigation, and actions on dashboards and alerts. The listing states that no self-hosting is required.